`/build-website` is a command in the SearchAtlas Toolkit plugin on the Claude marketplace. It generates a brand new marketing website from brand vault data, working through SearchAtlas Website Studio. The process is guided end-to-end, starting with brand intake and continuing through market research, design selection and content generation.